Three PDFs and a card statement

A freelance photographer sits down at the end of the quarter with statements from her checking account, her business credit card and a small brokerage account. She wants the transactions in rows and columns so she can sort them, and she does not trust herself to retype them without dropping a line.

Basic Money, a plugin listed in the Claude marketplace, is aimed at this chore. Its listing describes it in one sentence: "Bank, card and brokerage statements to spreadsheets, each one checked to add up." All three of her document types are named there: bank, card and brokerage. The output is spreadsheets, and according to the listing each one is checked to add up, which addresses her worry about missing lines.

She can find the listing at claude.com/marketplace/plugins/basic-money.